The `returns` skill in the support desk example of Anthropic's anthropics/single-agent-loop-kit repository ends with the step that follows a successful return request: "Once the return exists, give the customer the RMA id and the label link." The agent, which serves the made-up company Tamberwick Home, starts the return with the `start_return` tool and passes on those two items after the return has been created.